# How to place rule files for the Claude Code security-guidance plugin

The security-guidance plugin has Claude review its own code changes for vulnerabilities. You extend it with two files: `claude-security-guidance.md`, a plain-language checklist for its model-backed reviews, and `security-patterns.yaml`, which adds string-match rules to the check that runs on each edit. The lookup locations stay the same however the plugin was enabled.

**1. Pick the scope by asking who needs the rule.**

- For every project on your machine, use user scope: `~/.claude/claude-security-guidance.md`.
- For everyone working in one repository, use project scope and commit the file: `.claude/claude-security-guidance.md`.
- For personal overrides in one repository, use project-local scope: `.claude/claude-security-guidance.local.md`. List this file in your `.gitignore`.

`security-patterns.yaml` is looked up in the same locations.

**2. Write the guidance.**

```markdown
# Security guidance for this repo

- All routes under `/admin` must call `require_role("admin")` before any database read.
- Use `crypto.timingSafeEqual` for token comparison instead of `===`.
```

**3. Keep the total short.** The plugin does not stop at the first file it finds. It reads each location that exists and joins the contents together, and the guidance from all scopes shares a single 8 KB cap. A 5 KB user file and a 2 KB project file leave about 1 KB for the project-local file.

**4. Use device management for organization-wide rules.** An administrator pushes the user-scope file into `~/.claude/` on each machine, where it applies to every project.

Guidance is additive only. A line telling the reviewer to ignore a vulnerability class does not suppress those findings. The YAML patterns file needs PyYAML to be importable, which the plugin does not install; `security-patterns.json` has the same schema and works on any Python install.